**How a failed S3 mount or copy is reported in Anthropic's beta sessions**

A mount that fails, a copy that fails, or a `working_directory` that cannot be created all surface the same way in a session with an `s3_mount` or `s3_object` resource. Anthropic's beta API, whose sessions are under `/anthropic/v1/sessions`, reports them as events in the session. The event type is `session.error`, and it may also carry causes beyond these three.